Claude's three main MCP connector error messages, shown on claude.ai and in the desktop app, each point to a different stage of failure:

- "Couldn't reach the MCP server" means Claude can't complete the connection handshake with the server.
- "Authorization with the MCP server failed" means the OAuth sign-in flow starts but doesn't complete, or the server URL redirects to a different host.
- "Unexpected error while invoking tool" means the connector is connected but a tool call fails.

Each message covers several possible causes on the server developer's side.